**`/comp-analysis`**

`/comp-analysis` is the slash command in Anthropic's HR Plugin that analyzes compensation data. Its scope covers benchmarking, band placement and equity refresh modeling.

```
/comp-analysis
```

The user either uploads comp data or describes their compensation bands. The command then returns market comparisons, band placement analysis and recommendations for adjustments. The HR Plugin is designed primarily for Cowork and also works in Claude Code.